**Where `2026-10-21` and `managed-agents-2026-04-01` go**

Two dated values appear in Anthropic's sample call for permanently deleting a memory store through the Claude API on Amazon Bedrock, and they are easy to mix up. The plain date `2026-10-21` is the version, sent as `anthropic-version: 2026-10-21`. The identifier `managed-agents-2026-04-01` is the beta value, sent as `anthropic-beta: managed-agents-2026-04-01`. The endpoint receiving them is the beta Delete a Memory Store operation, which lists both headers as optional.